Thirty days is the normal window for getting your sessions back after stopping a Claude Code Remote Control server, the process that exposes local sessions to claude.ai/code and the Claude app. Two things shorten it: a smaller `cleanupPeriodDays` setting, and having first run the server in that directory on a version earlier than Claude Code v2.1.323, where roughly four hours can still be the limit. Inside the window, go to the same directory and run `claude remote-control` again. Any session still marked offline reconnects when you open it and send it a message.